**A credential that stops working 365 days after setup**

If you run your own workers for a self-hosted Claude Managed Agents server, plan a key replacement before 365 days have passed, because the key those workers use stops working then. The expiry is printed next to an ID that begins with `etok_`. Both values belong in a secret manager together with the key, and you have to save the key right away, since it's shown only once. The credential in question is the environment key, the `sk-ant-oat01-...` value that `cma-server-admin bootstrap` prints as `ANTHROPIC_ENVIRONMENT_KEY`.